Decide four things before clicking **Create** on the Claude Console's OAuth apps page to set up signing in with Claude, a beta feature. The address that the browser comes back to after sign-in, either in your product or on your connector's authorization server, goes in **Redirect URI**. Your client type goes in **Authentication mode**. The label that users read while approving a sign-in goes in **App name**. The capability, **Sign in with Claude for individuals** and nothing else, goes in **What the app can do**.